A lab technician, Adaeze, scripts an agent that starts long sample analyses. When the model signals that it has nothing to do until an analysis finishes, she wonders whether Anthropic's servers will hold the conversation open and resume it for her.

They will not. In the Claude beta Messages API, the model gives that signal by calling the wait tool, `BetaWaitTool20261101`, and the API does not wait. The timing belongs to Adaeze's script. After a `wait` call, she sends her next request when one of these happens:

- A result is ready.
- Any `timeout_seconds` in the `wait` call's input has passed.
- Her own `max_wait_seconds` has passed.

Her script therefore watches the analysis and the clock together. If the analysis is still unfinished when one of those time limits passes, she sends the next request anyway.